A request names `claude-opus-5-6`, yet the very first event of the Claude API stream reports another model. Two situations explain this when server-side fallback is on, which is the beta (`server-side-fallback-2026-07-01`) that retries refusals on another model within the same call. The refusal may have happened before any output was produced, or sticky routing may be in effect. In both, the fallback model is named from the start. That first event is `message_start`, and it can carry either the requested model or the fallback model.